**No servers to spare, or servers already waiting**

A solo founder making a crossword generator has no machines on which an agent could execute scripts. Her friend, who writes thermostat firmware, has the opposite situation: a rack of build servers where he wants his agent's commands to run.

Claude Managed Agents, a beta feature under the header `managed-agents-2026-04-01`, has an option for each of them. The sandbox where an agent runs is configured through an environment. The founder creates an environment with `type: cloud`, which configures a cloud sandbox. With the Python SDK:

```python
environment = client.beta.environments.create(
    name="crossword-builder",
    config={
        "type": "cloud",
        "networking": {"type": "limited"},
    },
)
```

The firmware developer should look at self-hosted sandboxes instead. They are the alternative to cloud environments and exist for running sandboxes on one's own infrastructure.